**The terminal trick doesn't save the server's key**

An engineer at a robotics startup sees "SSH host key verification failed" in Claude Desktop. He connects from a terminal to record the new server's key, as he has on other machines, but nothing is saved and the error returns.

His Claude Desktop SSH remote session uses the device's OpenSSH client, and `StrictHostKeyChecking yes` applies to this host. Under that setting, connecting from a terminal doesn't record the host's key, so repeating the attempt won't help.

He or his administrator has two ways to fix it:

- Check the host's key, then add it to the system-wide `known_hosts` file.
- Give the host a certificate from the organization's host certificate authority.

Where `StrictHostKeyChecking yes` doesn't apply, the ordinary fix remains: connect from a terminal on the device to check and record the current key, then retry.